**What happens to a prompt when no verdict arrives?**

During an outage of the AI security server, or while its verdicts are timing out, a Claude Enterprise organization using Inference hooks gets one of two outcomes that it picked in advance. Letting the request reach the model with no inspection (fail open) corresponds to **Allow the request**. Halting inference (fail closed) corresponds to **Block the request**. Both choices are made in the **Mode** dropdown menu under **Failure handling**. The remaining entry there, **Shadow mode**, exists for rollout and isn't a policy for failures.